**Questions and Answers on the CodeWords Plugin for Claude**

*What can be built with CodeWords?*
CodeWords is a Claude marketplace plugin, and its listing offers two options. A user can build a full-stack web app, or a user can build a backend automation.

*Where does a CodeWords web app end up?*
The listing says that full-stack web apps are deployed to the user's own URL.

*Which services can a backend automation reach?*
Slack, Gmail, and Notion are the named examples. The listing states that backend automations also connect to "hundreds of other services."

*Does the plugin include tools for user secrets?*
Yes, there are four. They are `set_user_secret`, `get_user_secret`, `delete_user_secret`, and `list_user_secrets`. The first three names use the singular "secret", while the list tool uses the plural.

*Which tools fall outside the service, workflow, and secret groups?*
Most CodeWords tool names refer to services, workflows, or user secrets, but four stand apart. These are `search_templates`, `consult_docs`, `todo_write`, and `run_code`.

*Is `run_code` the same tool as the one named for running workflows?*
No. CodeWords lists `run_code` and `run_workflow` as two separate tools.

*How much of the tool set do the secret tools and the four standalone tools cover?*
CodeWords provides 20 tools in total. The four user secret tools and the four standalone tools account for eight of them, and the remaining twelve are service and workflow tools.